Partway through speeding up a Claude API application, an agent may find that the next piece of work fits another workflow better than the latency one it is running. The claude-api skill provides for that: its latency workflow, invoked as `/claude-api latency-optimize`, can pass the work along. The receiving workflow is one of four, namely `hillclimb`, `build-eval`, `preserved-thinking-migration` or `prompt-audit`. Spend is a separate matter, covered by the sibling workflow `cost-optimize`.